A newsroom's operations developer built a dashboard showing when Claude last used each archive login. Newly added entries crash the date parser, and another entry shows an old time although Claude called that service moments ago.

Both symptoms match how `last_used_at` works on a Bundle credential in the Claude Tag API (beta, Claude Enterprise organizations only). The field is an RFC 3339 timestamp of the credential's last use. Until a credential has been used once, the value is `null`, which appears as `None` in the Python SDK, `nil` in Ruby and `time.Time{}` in Go. The timestamp can also trail the most recent use.

The dashboard should display "never used" for the empty value and skip parsing it. It also shouldn't treat an older timestamp as proof that a recent call went without the credential.